Amara is a freelance consultant with one client on Microsoft's cloud and two on Google's. Each wants her coding assistant to run through its own provider, and she keeps mixing up how to switch.

In Claude Code, the provider is chosen with an environment variable. For the Microsoft client, `CLAUDE_CODE_USE_FOUNDRY` selects Microsoft Foundry. Google needs more care, because two variables point to two separate offerings. `CLAUDE_CODE_USE_VERTEX` selects Google Cloud's Agent Platform, while `CLAUDE_CODE_USE_ANTHROPIC_GOOGLE_CLOUD` selects Claude Models on Google Cloud (Anthropic managed). She asks each Google client which offering it uses and notes the matching variable.

Because a variable set in the shell lasts only for that terminal session, Amara opens one terminal per client and sets that client's variable there before launching `claude`.